**Reading tag values, and their capitalization, in usage rows**

Code that looks up a tag value in a usage row should not assume the key comes back exactly as sent, because tag key matching is case-insensitive and the row may use different capitalization. This applies to the Claude API's `GET /v1/organizations/analytics/usage` endpoint (beta, unavailable with HIPAA readiness enabled). Values sit two levels deep, first by namespace and then by key:

```json
{"claude_project": {"cost_code": "CC4410"}}
```

Usage lacking a value for the key shows null there. The map is the `group.tags` field, which is null altogether when no tag was included in `group_by[]`.